In the privacy-legal plugin of anthropics/claude-for-legal, the cold-start-interview skill tells Claude to read all three of the team's seed documents. They are the privacy policy (given as a URL or a file), the DPA (data processing agreement) template and one reference PIA (privacy impact assessment). Claude is to extract the policy commitments, the DPA positions and the PIA structure, noting any deltas between the DPA positions found and the positions stated.